Can an agent loop refresh an MCP server's authorization token between turns of a message thread (beta) on the Claude Messages API? It can, because the token is the one exempt part of `mcp_servers`. The rest of `mcp_servers` has to be identical from request to request, as do `model`, `thinking`, `tool_choice`, `output_config`, `context_management`, top-level `cache_control`, the `skills` inside `container`, and the set of `anthropic-beta` values. These values, which stay constant for the whole thread, are called its fixed fields.